Scanning a rendered manifest, an engineer at a craft brewery spots one image digest she doesn't recognize in the update for Claude's connection to the fermentation dashboards. The other entries match her notes, and she is tempted to proceed.

She should stop. During an MCP tunnel upgrade in Claude Enterprise, only digests that were verified or built for the release may be deployed. On Helm, that means continuing only if each `image` in `rendered.yaml`, the output of `helm template`, has such a digest. One unknown entry is enough to halt.

Her colleague who runs a Docker Compose install is bound by the same rule, with an added reason: the daily renewal also runs the image in `PROXY_IMAGE`. An unverified digest in that `.env` setting would therefore be run by the renewal too, so both `PROXY_IMAGE` and `TUNNEL_CLIENT_IMAGE` should hold verified or self-built digests.